Cache diagnostics, one of the prompt caching features of Claude Platform, is a tool for investigating cache misses. Prompt caching reuses a prompt prefix that a recent request cached, and a miss is a request that does not get that reuse. The diagnostics feature takes a request, compares it with your previous one, and reports where the prompt prefix changed.